**About a million characters**

Roughly one million characters is the point past which Claude Code stops accepting a message addressed to another session on the same machine. The count applies to the serialized form of the message. A sender that goes over gets a refusal stating the exact sizes, and the target session receives nothing at all from that attempt. This is the same-machine size cap of cross-session messaging, the Claude Code feature through which Claude passes plain text from one of a user's sessions to another with the `SendMessage` tool.